The HIPAA-ready configuration is one of the four compliance credentials that Anthropic maintains for its commercial products, such as Claude for Work and the Anthropic API. Anthropic states that a BAA is available with it. The statement concerns the commercial products, while consumer products such as Claude Free, Pro and Max, including Claude Code used from accounts on those plans, have their own separate coverage. Anthropic's Trust Portal offers more information on its compliance credentials.